**Q: I'm adopting the openshell-policy example from claude-quickstarts for Claude Managed Agents. I assume it already wires my secrets in through OpenShell, so the agent only sees placeholders?**

It does not. NVIDIA OpenShell 0.1.2 can inject credentials at egress, but openshell-policy doesn't use that feature. Two pieces are unimplemented: a dispatcher that attaches a provider per sandbox from your secret store, and ceilings (the signed files capping each kind of agent's network access) that say which credentials may bind to which hosts, which would bring bindings under the proof. Its architecture document therefore says not to put secrets in a sandbox's environment or files. Whether `openshell-prover` models `credential_binding` is still to be checked, so treat any rule that sets it as unproved.